The ClickHouse plugin is a Claude Code plugin that appears in the Claude plugin marketplace. Its listing names three kinds of content in the bundle: skills, rules and MCP. The skills are described as ClickHouse best practices. Together these parts form a single plugin aimed at people who keep databases in ClickHouse Cloud and want Claude to work with them.